`with_options()` on an Anthropic Python SDK client does two things that matter for OpenTelemetry tracing. It returns a copy of the client, and it substitutes the `open_telemetry` value you pass for the entire existing option, with no merging of keys. An override should therefore start from `{**client.open_telemetry, ...}` so that settings such as the tracer provider and content mode remain in the copy.

```python
from anthropic import Anthropic
from opentelemetry.sdk.trace import TracerProvider

provider = TracerProvider()
client = Anthropic(
    open_telemetry={"tracer_provider": provider, "traces": {"content_mode": "content"}}
)

tagged = client.with_options(
    open_telemetry={**client.open_telemetry, "conversation_id": "conv_42"}
)
```